Manual policy research may be needed when no coverage policy can be found for a prior authorization request. For that reason, the default rules of Anthropic's Prior Authorization Review Skill leave two options open in this situation: recommend PENDING, or continue. It is the only row in its table that offers a choice of action. The rule appears in the Lenient Mode decision table of `references/rubric.md`, part of the prior-auth Claude Code skill for health insurance payers in the anthropics/healthcare repository on GitHub.